**My prompt is tuned and Claude's ticket classifications look good. Is integration just dropping the script onto a server?**

There's design work left. Proper integration means deciding how the Claude-based ticket routing script fits into the architecture of your greater ticket routing system. The main decision is between two approaches. You can go push-based, letting the support ticket system trigger your routing service through a webhook event, or pull-based, having your code fetch the latest tickets on a schedule and route them at that moment. The APIs that your support ticketing system provides drive that choice. Whichever approach you adopt, you also need to wrap the script in a service.